A market research tool built on the Claude API pulls in web results about competitors, and the token bill keeps climbing. Most of what lands in the prompt is irrelevant text, and the developer has started sketching a scraper of his own to trim pages before Claude reads them.

Dynamic filtering covers this need. Added on February 17, 2026, it is supported by both the web search tool and the web fetch tool on the Claude API. It uses code execution to filter results before they reach the context window, which is the text the model works from when responding.

Because the filtering happens ahead of the context window, discarded material doesn't take up room there. The benefits are better performance and reduced token cost. For this developer, using Claude's web search and web fetch tools with dynamic filtering addresses the problem his scraper was meant to solve.